**Review checklist: accessibility and interactive controls in Canopy**

The build plan for Canopy, a JIRA-like app, appears as `prompts/canopy/BUILD_PLAN.md` in Anthropic's riv2025-long-horizon-coding-agent-demo repository, which was made for the AWS re:Invent 2025 demo and has since been archived. An implementation can be checked against the plan's accessibility requirements together with the control styles and animations they touch.

1. **Contrast.** Colors must meet the WCAG AA minimum, which the plan states as 4.5:1 for text.
2. **Focus.** Every interactive element needs a visible 2px focus ring. Inputs spell this out: the resting border is 1px solid #E5E1DB, and focus switches it to #D4A373 with a 2px ring.
3. **Input dimensions.** A single-line input should measure 36px in height, with 8px 12px padding and a 6px border radius.
4. **Keyboard.** The whole app must be navigable without a mouse.
5. **Screen readers.** All controls carry ARIA labels.
6. **Zoom.** Font scaling must work up to 200% zoom.
7. **Reduced motion.** The app must respect `prefers-reduced-motion`.

The last item sits alongside a set of timed micro-interactions, the small animations that respond to user input. Buttons scale to 1.02 on hover over 150ms and to 0.98 on click over 100ms. Cards lift on hover over 200ms, and ticking a checkbox draws its checkmark in over the same 200ms. Opening a dropdown fades and slides the menu down in 150ms, while a toast notification takes 300ms to slide in from the top. A reviewer therefore confirms both that these timings match and that the reduced-motion preference is honored.